**"Stop serving the old certificate" on Helm and on Docker Compose**

"Stop serving the old certificate" is its own step in replacing the certificate authority (CA) of a server certificate supplied to a Claude Enterprise MCP tunnel, and it comes after the new certificate is deployed. On Helm it is a rollout restart in each cluster. On Docker Compose it is confirming, per host, that the proxy reloaded the certificate or that its containers were created again after the copy. The tool-call test waits until each install serves the new certificate.